Priya, chief of staff at a growing software company, is splitting up administrative chores for its Claude Enterprise organization. Before assigning anyone, she needs to know which pieces of administration can be handed out separately and where to find them.

The list is on the Permissions tab of a custom role. Navigate to Organization settings > Roles, open an existing role or click "Add role," and select Permissions, which sits between the Capabilities and Connectors tabs. It shows seven admin areas:

- Identity & Access
- Billing
- Analytics
- Privacy
- User Management
- Libraries
- Directory

Each area takes its own setting of "No access," "Can view" or "Can manage." Priya can therefore give an "Engineering Lead" role view access to Analytics and a "Finance" role access to Billing, while neither becomes an Owner.